The final reply, the transcript, and files Claude created are the three things a grader can inspect when a Claude Code plugin is tested. They come from a session that was started fresh for the occasion, isolated and non-interactive, with the plugin loaded. In that session Claude receives the case's prompt and stops either on finishing or on hitting the case's turn or time limit. `claude plugin eval` repeats this sequence for each run of a case.